**`meta` and `phase()` in a dynamic workflow script**

A Claude Code dynamic workflow is a JavaScript orchestration script that Claude writes to coordinate subagents. In that script, the `meta` export declares the workflow's name and its phases, and `phase("...")` marks which phase the agents that follow it belong to.

```javascript
export const meta = {name, description, phases}
phase("...")
```

The progress UI uses the declared phases as groups and places agents under them while the workflow runs.